`.claude/settings.json` is a file where a Claude Agent SDK project can keep its permission rules: allow rules, deny rules, and ask rules for the tools Claude uses. Claude Code picks these rules up by default, with no extra option required. That changes once the app sets `setting_sources` in Python or `settingSources` in TypeScript. After either option is set, the list has to contain `"project"`, or the rules in `.claude/settings.json` don't apply to the session.